Between site visits, a landscape contractor checks her planting schedule on a phone, and in the evening she works at a laptop. She wants to know on which devices she can request edits to that schedule, a Claude artifact, without returning to the chat. Anthropic's Claude changelog entry of November 30, 2026 names the places where the beta for asking Claude from inside an artifact was rolling out: Claude on the web, Claude Desktop, and mobile browsers. On her phone, the listed route is a mobile browser; on the laptop, she can use Claude on the web or Claude Desktop. The rollout covered some Pro, Max, and Ultra accounts, so her plan and whether the beta had reached her account both matter.